**Claude won't switch a Cowork thread to Claude Haiku 4.5**

If you want Claude Haiku 4.5 in a Cowork thread, or as the model that new threads start with, select it yourself: any model can be chosen in the thread or in the project's settings. Asking Claude to make that switch won't work, since it avoids models that Claude Desktop knows can't run Auto mode. A model unrecognized by Claude Desktop is likewise skipped as long as the chat or thread is in Auto mode. This holds in organizations running Claude Desktop with their own model provider and the project coordinator on.